**I'd like to show live transcript text in a Zoom Video SDK app on Windows. Which callbacks deal with transcription, and is there one for errors?**

There are four on `IZoomVideoSDKDelegate`, the SDK's callback interface, and one of them handles errors. As the Windows API reference in the partner-built Zoom plugin (Anthropic's knowledge-work-plugins repository) declares them, `onLiveTranscriptionStatus` receives a status value, while `onOriginalLanguageMsgReceived` and `onLiveTranscriptionMsgInfoReceived` each receive an `ILiveTranscriptionMessageInfo* messageInfo`. The error callback, `onLiveTranscriptionMsgError`, takes two `ILiveTranscriptionLanguage*` arguments named `spokenLanguage` and `transcriptLanguage`.

```cpp
virtual void onLiveTranscriptionStatus(ZoomVideoSDKLiveTranscriptionStatus status) = 0;
virtual void onOriginalLanguageMsgReceived(ILiveTranscriptionMessageInfo* messageInfo) = 0;
virtual void onLiveTranscriptionMsgInfoReceived(ILiveTranscriptionMessageInfo* messageInfo) = 0;
virtual void onLiveTranscriptionMsgError(ILiveTranscriptionLanguage* spokenLanguage,
                                        ILiveTranscriptionLanguage* transcriptLanguage) = 0;
```